# Choosing an MCP Server Type for a Claude Code Plugin: A Decision Guide

The plugin-dev plugin, in the anthropics/claude-plugins-official GitHub repository, has a skill called mcp-integration for connecting Model Context Protocol (MCP) servers. Its reference file, server-types.md, describes the server types supported in Claude Code plugins and says what each suits best. Three of those types are weighed here.

**Is the server a local tool, a custom server or an NPM package?** The reference recommends stdio (standard input/output). The server runs as a local child process and is described by `command` and `args`; the reference's stdio examples carry no `type` field. An optional `env` object passes variables such as `"LOG_LEVEL": "debug"`.

```json
{
  "my-server": {
    "command": "node",
    "args": ["${CLAUDE_PLUGIN_ROOT}/servers/my-server.js"]
  }
}
```

**Is it a cloud service, or does it authenticate with OAuth?** SSE (Server-Sent Events) is the recommended type. The server is hosted, reached over HTTP, and streams through server-sent events. GitHub's `https://mcp.github.com/sse` is the official service the reference names, and a developer can also deploy a server of their own and expose it via HTTPS plus SSE. Custom headers go in an optional `headers` object.

```json
{
  "hosted-service": {
    "type": "sse",
    "url": "https://mcp.example.com/sse"
  }
}
```

**Does it use token-based auth and stateless interactions?** The HTTP (REST API) type fits, using standard HTTP requests. Credentials travel in `headers`, for example `"Authorization": "Bearer ${API_TOKEN}"`.

```json
{
  "api": {
    "type": "http",
    "url": "https://api.example.com/mcp"
  }
}
```